**I've run plenty of scANVI label transfers, but this one is odd: every single cell in my new dataset got one identical cell type. What would make it collapse like that, and where should I look first?**

Anthropic's bio-research plugin covers this case in the label transfer reference of its scvi-tools skill, under the issue "All same prediction". The stated cause is "Query too different", the query being the new, unannotated dataset that you map onto a model trained on an annotated reference. Its solution has two parts: check data quality, and try a different reference. In practice that means examining the quality of your data and repeating the scANVI mapping against another annotated reference dataset.